**Q: I mostly want to pull data out of AthenaHQ while chatting with Claude, things like citation rates and competitor figures. What are the tools for fetching information named?**

The retrieval tools listed for the AthenaHQ plugin for Claude start with `get_` and include:

- `get_ai_search_value`
- `get_attribute_metrics`
- `get_attribute_time_series`
- `get_attributes`
- `get_brand_facts`
- `get_citation_rate_cumulative`
- `get_citation_rate_time_series`
- `get_competitor_attribute_metrics`
- `get_competitors`

Two of the names refer to citation rate and two to competitors. AthenaHQ measures how brands appear across AI answer engines. In Claude-authenticated sessions, returned results exclude Claude-sourced answer text and the prompt, source and finding records derived from those answers, while other supported engines remain available.